# Questions and answers: when a cross-app task with Claude for M365 seems stuck

These answers cover working across apps with the Claude add-ins for Excel, PowerPoint, Word, and Outlook, a feature for Pro, Max, Team, and Enterprise plans that requires signing in with a Claude account directly. It is not supported through Amazon Bedrock, Google Cloud Vertex AI, Microsoft Foundry, or an LLM gateway.

**I asked Claude to summarize a Word document into PowerPoint slides, and the slides haven't changed. Why?**

Claude goes through open files sequentially. It may still be busy with an action when you look at the presentation. Wait until that action ends, and then check the target file, meaning the one that was supposed to receive the change.

**Claude finished, and I still see nothing new. What now?**

Ask Claude to refresh the file or to re-read it. That extra request may be necessary when changes aren't showing in the other app.

**Is a missing change the same problem as Claude not seeing my file?**

No, the two have different remedies. A file that Claude doesn't see calls for two setup checks. The Claude add-in must be activated in the app where the file is open, and working across apps must be turned on in the add-in settings, where the toggle is labeled "Let Claude work across files". Team and Enterprise plans have that toggle off by default.

**Which checks apply to which symptom?**

| Symptom | What to do |
|---|---|
| Claude doesn't see an open file | Activate the add-in in that app, and turn on working across apps in its settings |
| Changes aren't appearing in the other app | Wait for the current action to finish, check the target file, and ask Claude to refresh or re-read it if needed |